Chatting with Claude and building software with Claude start from different places. Building on Claude Platform involves choosing a model, picking how to build and installing an SDK. A person who simply wants a conversation with Anthropic's model, to experience AI firsthand, has a dedicated destination instead: they visit claude.ai.